A freelance developer is planning an agent project for a client and needs to separate the features he can start using from the ones he has to ask permission for first. Getting this wrong would throw off his schedule.

As of Anthropic's May 19, 2026 announcement, the features of Claude Managed Agents on the Claude Platform sat at two different stages. Outcomes, multiagent orchestration, and memory were in public beta as part of Managed Agents. Dreaming, the scheduled process that reviews agent sessions and curates memories, was in research preview, and developers had to request access to it. His plan on that date would therefore treat dreaming as dependent on an access request. For getting started, Anthropic pointed developers to its documentation and to the Claude Console for deploying a first agent.